The Claude Academy connector, a Model Context Protocol (MCP) server that lets Claude search and read Anthropic's free learning site, is added to Claude Code with one command:

```
claude mcp add --transport http claude-academy https://academy.claude.com/mcp
```

The command registers the server under the name `claude-academy` using the HTTP transport. Afterward, running `/mcp` inside Claude Code shows it as connected.